Claude Platform on AWS is the AWS offering where OpenTelemetry tracing in the Anthropic SDK is available for Managed Agents as well as the Messages API. Amazon Bedrock and Amazon Bedrock (bedrock-runtime) each list the Messages API as their only supported API for this feature. Across all three offerings, the support that is listed applies to every Claude model.